Whether Anthropic's content delivery network (CDN) stays passive decides how much the encryption of a Claude Enterprise MCP tunnel protects you from it. A CDN limited to forwarding or logging can't read requests on their way from Anthropic to your proxy. One that has been compromised can take an Owner's claude.ai session, or grab the connect token and setup token as they pass, then add a certificate authority (CA) it controls and have your requests delivered to it. The layer that stops the first case but not the second is the tunnel's TLS session.